`BetaOrganizationTunnelToken` is the object returned by Reveal Tunnel Token, the Claude Admin API endpoint that gives an MCP tunnel's connection token. It has three fields: `type` is always `tunnel_token`, `id` is a string identifying the current token value, and `tunnel_token` is the connection token as a string. The endpoint is deprecated and will be removed after a migration window.

```json
{
  "id": "ttkn_bb97000eaec162831399ca9b6684a4fdf5be49ace5683057b017aab5c87e19e0",
  "tunnel_token": "eyJhIjoiRVhBTVBMRSIsInQiOiJFWEFNUExFIiwicyI6IkVYQU1QTEUifQ==",
  "type": "tunnel_token"
}
```